Anthropic's Business Associate Agreement (BAA) is available only to customers who use Anthropic's HIPAA-eligible services. Those services include ones that qualify for zero data retention (ZDR), the arrangement under which Anthropic does not store inputs or outputs except where needed to comply with law or combat misuse or harm. A customer that uses none of the HIPAA-eligible services cannot obtain the BAA.